Ranges such as `=2.1.0`, `>=1.4`, `^2.0` and `~2.1.0` follow node-semver, and a Claude Code plugin author uses them to say which releases of another plugin are acceptable. When that other plugin is git-backed, the range can resolve only if its maintainer tags releases, so this is worth confirming first. The range is written as a string in the `version` field of an object in the plugin's `dependencies` array:

```json
"dependencies": [{ "name": "secrets-vault", "version": "=2.1.0" }]
```